**Q: A 429 always clears if you back off long enough, but my Claude API calls have failed for hours, even with the SDK retrying. There's no `retry-after` header either. What gives?**

You may have reached your usage tier's monthly spend cap. While usage is paused for that reason, Claude API requests return HTTP 429 with error type `rate_limit_error`. That is the same type that an ordinary rate limit uses, which makes the two easy to confuse. The spend-cap response, however, carries no `retry-after` header.

Backing off won't clear it. Every retry, including the SDK's automatic retries, fails until access resumes. That happens at 00:00 UTC on the first day of the next month, or earlier if your organization moves to a higher tier. On the Messages API, confirm the cause by checking whether `error.details.error_code` is `enforced_spend_limit_reached`.